Mei builds her own sandbox images and pushes them to her company's registry under a tag that never changes. After her latest upgrade, Helm reported success, yet nothing restarted and the cluster still runs last month's code.

The `cma-sandboxes` Helm chart for Claude Managed Agents sandboxes names its images by its own version. Images pushed under the tag the cluster already runs restart nothing, and `helm upgrade` still reports success. For mirrored or self-built images, Mei pushes the newer ones under the newer release's version first, and if her settings file sets `image.tag`, she changes it to that tag.

Pinned digests have the same effect: when the file holds the two digests, they must be replaced with the newer release's, or the old images keep running. On GKE, a 0.1.0 dispatcher image stops instead in both cases, unless `gke.sandboxAPIVersion` is `v1alpha1`.